"Undecided" is a legitimate outcome when Claude configurations (combinations of model, effort and thinking) are compared for latency on an eval. It goes to a configuration whose quality estimate landed within the noise of the quality bar, was run through another pass, and remained within the noise. The first close result does not settle the matter in either direction, whether it sat slightly above the bar or slightly below. This is what a measured latency search means by saying that its quality test cuts both ways.